**I'm new to running an online shop and a friend mentioned Windsor.ai for Shopping Feeds. What would I actually get to see with it in Claude?**

Going by its Claude marketplace listing, the Windsor.ai for Shopping Feeds plugin shows three kinds of information. First, it identifies the products that are disapproved or demoted and gives the reason. Second, it breaks product status down by country and destination. Third, it reports spend, revenue and ROAS (return on ad spend) for each product in Google Shopping and Performance Max, Microsoft Shopping and Meta catalog ads. The listing adds that these per-product ad figures appear next to free listing clicks.